**Q: Plain exponential backoff doesn't suit my Zoom bots. Other options?**

The Zoom plugin's Meeting SDK Bot (Linux) guide shows three variants for the reconnection delay. Linear backoff multiplies the base delay by the attempt number. Capped exponential backoff uses `std::min` to hold the delay at no more than 30000 ms (30 s). Jittered backoff adds a random delay with `rand() % 1000` milliseconds to avoid a thundering herd, meaning many clients retrying at the same moment.

```cpp
// Linear
int delay_ms = config.reconnect_base_delay_ms * reconnectionAttempt;

// Capped exponential
int delay_ms = std::min(
    config.reconnect_base_delay_ms * (1 << (reconnectionAttempt - 1)),
    30000  // Cap at 30s
);

// Jittered
int base_delay = config.reconnect_base_delay_ms * (1 << (reconnectionAttempt - 1));
int jitter = rand() % 1000;
int delay_ms = base_delay + jitter;
```

These are alternatives, so pick one definition of `delay_ms`.